**Q: I've always started Claude's answer for it by putting a half-written assistant message last. That works on every model, right?**

Not on every model. The technique is called prefill. In the Claude Messages API, when the final entry in `messages` has the `assistant` role, the response continues immediately from that content, which constrains part of the answer:

```json
[
  {"role": "user", "content": "What's the Greek name for Sun? (A) Sol (B) Helios (C) Sun"},
  {"role": "assistant", "content": "The best answer is ("}
]
```

This works only on models that support prefill. On models that don't, creating a message that ends with a partial `assistant` response returns a 400 error. Confirm that the model named in your request supports prefill before you rely on it.